**Q: After I gave `build_server` a custom config, no change ever gets applied on my commerce-agents merchant MCP server. Why is everything held?**

Check `require_host_approval` in your config. The merchant-mcp-server in anthropics/commerce-agents has a `default_config` that sets `require_host_approval=False`. The reason is that on the Managed Agents path, approval comes from the platform's `always_ask` prompt on `apply_change`, the tool that makes the live write. A `MerchantAgentConfig` that you pass to `build_server` is used as given, so it does not pick up that value from `default_config`. Set `require_host_approval=False` in your config too; otherwise every apply is held. The server prints a notice at startup in that situation, so its startup output is a quick way to confirm the cause.